**`needs you to sign in again` for an MCP server in Claude Code**

```text
MCP server "<name>" needs you to sign in again (run /mcp to re-authenticate)
```

Claude Code shows this message when a remote MCP server rejects the credential on a tool call partway through a session, for example because a sign-in or token expired. The wording applies to servers that you sign in to from Claude Code, and claude.ai connectors are among them. To recover, run `/mcp`, select the server, and sign in again from its menu.